File comparison is the sixth slash command pattern in the command-development skill of Anthropic's plugin-dev plugin for Claude Code. Its template has no frontmatter and consists of one line, in which the @ file reference syntax is attached to the first and second positional arguments, `$1` and `$2`:

```markdown
Compare @$1 with @$2...
```

Diff analysis and migration planning are the uses the skill lists for it.